A newly appointed group leader in plant genetics has described her first big project concept to Claude. She now wants to know which steps will test it before she commits her lab to it.

In the scientific-problem-selection skill, from the bio-research plugin in Anthropic's anthropics/knowledge-work-plugins repository, the "Pitch an Idea" workflow takes the user through the early stages of problem selection and evaluation with four modules. Skill 1, Intuition Pumps, refines and strengthens the idea. Skill 2, Risk Assessment, identifies and manages project risks. Skill 3, Optimization Function, defines success metrics. Skill 4, Parameter Strategy, determines what to fix and what to keep flexible.

Claude begins these modules after she has given a short version of the idea and then more detail on her aim, her plan, the payoff and the major risks.